# Worked example: a contractor with three Claude for Government accounts

A contractor supports several agencies and holds accounts in three Claude for Government tenants, called A, B and C here. While on agency A's network, the contractor could sign in to any of them. Agency A wants work from its network to stay within tenants it chooses, so it sets up a tenant restriction, an allowlist that its proxy injects as a header.

**Gathering IDs.** Agency A's administrator no longer has the tenant ID that Anthropic provided during onboarding. The administrator contacts Anthropic support and asks for the tenant ID for the deployment.

**Writing the header.** Suppose the allowlist holds two tenants, A and B. The IDs are separated by a comma, the space after it is ignored, and the appliance may send the header name in any casing:

```text
Anthropic-Allowed-Tenant-Ids: umb_00000000-0000-4000-8000-000000000000, umb_11111111-1111-4111-8111-111111111111
```

**Results for traffic through the proxy:**

- The contractor signs in to tenant A or B with valid credentials, and the restriction does not interfere.
- The contractor tries tenant C. Because the check also runs at sign-in, the refusal appears at the sign-in screen rather than after authentication finishes. The page is titled **This account isn't permitted from this network**.
- An employee who belongs only to tenant A tries tenant B. Being on a network that lists B gives that employee nothing. The header only narrows access and never admits a user to a tenant they do not belong to, so valid credentials for B are still required.